**Federation issuers in Go are archived, not deleted**

A developer searching the Anthropic Go SDK (anthropic-sdk-go) for a Delete method on federation issuers will not find one. The operation offered instead is archiving, which is a POST to the issuer's path with /archive on the end: /v1/organizations/federation_issuers/{federation_issuer_id}/archive. Its result is an `*anthropic.FederationIssuer`. The method to call, with a context and the issuer's ID, is `client.Organization.Federation.Issuers.Archive`.

```go
// Signature
client.Organization.Federation.Issuers.Archive(ctx context.Context, federationIssuerID string) (*anthropic.FederationIssuer, error)
```